**Code review flagged my `create()` call with `max_tokens=128000`. Is the reviewer right?**

*I thought streaming was purely a display feature. This endpoint shows nothing live, so I used `client.messages.create()`.*

Your reviewer is right. For Claude Messages API requests with a large `max_tokens` value, and 128000 is such a value, the Anthropic SDK requires streaming to avoid HTTP timeouts. Streaming delivers the response as server-sent events, and those events keep the HTTP connection alive while Claude generates a long answer. Switch to the SDK's streaming call, which is `client.messages.stream(...)` in Python. Your endpoint still doesn't have to handle individual events: calling `stream.get_final_message()` on the stream gives back the complete `Message` object that `client.messages.create()` would have returned.